**`VectorIndex`**

`VectorIndex` is a custom Python class used in the RAG (Retrieval-Augmented Generation) walkthrough of the Claude Academy course "Claude with Amazon Bedrock". It serves as a vector database built from scratch, and it has two jobs: storing embeddings, which are numerical vector representations of text, and running similarity searches over them. The `add_vector` method handles storage and the `search` method handles lookup.

```python
store = VectorIndex()
store.add_vector(embedding, {"content": chunk})
results = store.search(user_embedding, 2)
```